# Four Misconceptions That Derail Claude API Cost Work

**"The usage and cost reports already show cost per task."** They supply the dollars, at no charge, but they do not say how many tasks those dollars completed. The per-task denominator has to come from the developer or from the application's own logs.

**"Writing to the prompt cache is billed like ordinary input."** Cache writes carry a premium that depends on duration. The 5-minute duration costs 1.25x input and the 1-hour duration costs 2x. The pricing page publishes this multiplier structure, and a calculation should read the values there instead of relying on recall.

**"We have an eval, so we can lower effort everywhere."** An eval validates only the traffic class it covers, where a traffic class is a distinct workload such as an interactive path or a nightly job. If the eval exercises the interactive path alone, then lowering effort or switching models on the nightly job is marked "needs an eval before applying", exactly as in a project with no eval. This applies to tradeoff levers, the ones that exchange cost for intelligence: budgets, effort, model choice, and multi-model architectures.

**"A cost lever that works for Claude works wherever Claude runs."** Feature availability varies by platform. A cost pass distinguishes six targets:

1. First-party Anthropic API
2. Claude Platform on AWS
3. Claude Models on Google Cloud (Anthropic managed)
4. Bedrock
5. Vertex
6. Foundry

The platform that the code targets is identified during scoping, since it filters which levers can be considered at all.